**More than one plugin seed directory in Claude Code**

*`CLAUDE_CODE_PLUGIN_SEED_DIR` takes one folder only, right? I've been merging two directories into one as a workaround.*

You can drop the workaround on Claude Code 2.1.79 or later. That release, from March 18, 2026, changed `CLAUDE_CODE_PLUGIN_SEED_DIR` to support multiple seed directories. Separate them with the platform's path delimiter, which is a colon (`:`) on Unix and a semicolon (`;`) on Windows.

A Unix value, with example paths:

```
CLAUDE_CODE_PLUGIN_SEED_DIR=/opt/seed-a:/opt/seed-b
```

The Windows equivalent:

```
CLAUDE_CODE_PLUGIN_SEED_DIR=C:\seed-a;C:\seed-b
```

Since the delimiter differs by platform, a script that sets this variable on both Unix and Windows machines needs a separate value for each.